Two teammates each add a tool called `list` to the same group of Model Context Protocol (MCP) tools. One lists invoices and the other lists customers. During code review, their lead notices that nothing in the name tells the two apart.

SEP-986, the MCP proposal on tool name format (created 2025-07-16, Final status), says that tool names SHOULD be unique within their namespace, meaning the grouping in which the names live. Two tools named `list` in one namespace go against that recommendation. The lead asks for distinct names and uses the dot, which the proposal allows for hierarchical and namespaced naming: `invoices.list` and `customers.list`.

For authoritative requirements she also checks the current MCP specification and its changelog, because SEP-986 is a historical record of the accepted design and does not reflect later protocol changes.